**PollSpawnHints failures on the Claude Code orchestrator**

*I have poll-error alerts for runners. What's the equivalent for the orchestrator?*

It is `ClaudeOrchestratorPollErrors`, a warning-level sample Prometheus rule for Claude Code self-hosted environments (public beta, Team and Enterprise plans). The orchestrator is the optional autoscaling process that starts runners as sessions queue, and this rule detects its failing PollSpawnHints calls:

```yaml
- alert: ClaudeOrchestratorPollErrors
  expr: sum by (pod) (rate(claude_code_self_hosted_orchestrator_poll_errors_total[5m])) > 0
  for: 2m
  labels: {severity: warning}
  annotations:
    summary: "Orchestrator {{ $labels.pod }}: PollSpawnHints failing ({{ $value | humanize }}/s over 5m)"
```

A five-minute failure rate above zero on any pod for two minutes triggers it. The counter's `error_kind` label separates `transport`, `timeout`, `5xx`, `429` and `4xx` failures, and the rule adds all five together per pod.